Up to 30 days is the retention period for data in code execution containers on the Claude API. One feature built on these containers has Claude run scripts in them that call the tools you define. That feature, programmatic tool calling, inherits the container retention, and so it is marked as not eligible for ZDR, short for zero data retention.